**Is there any real downside to pointing Claude Desktop at an `ssh.exe` in `AppData\Local`? It's easier for us to package.**

There is, so install the OpenSSH client under Program Files where your packaging allows it. Under `AppData\Local` on Windows, the user can replace the client and the files that it loads, and so can any program that runs as the user. On those devices the user can get around the `sshClientPath` and `sshHostAllowlist` settings.

A replaced client also sees SSH passwords and key passphrases, saved passwords included, along with everything that the SSH remote session sends and receives. If you still choose a per-user client, it needs Claude Desktop 4.4212.0 or later and belongs only on devices with one user.